Hana's filter script worked in her terminal, where it took the URL as `$1`, opened `./rules.txt`, and relied on variables from her profile. Under the proxy it found none of these.

Claude Code's self-hosted Agent Proxy runs its request hook, the executable named `request`, in a sparse setting. The hook runs as the proxy's account, with no arguments, no shell, and `/` as the working directory. The request arrives on standard input as HTTP/1.1. The environment has three variables:

* `PATH=/usr/local/bin:/usr/bin:/bin`
* `CLAUDE_AGENT_PROXY_REQUEST_ID`
* `CLAUDE_AGENT_PROXY_BODY_TRUNCATED`, set to `1` or `0`

The hook doesn't get the session's credential. Hana switches her rules file to an absolute path and reads the target from the request line:

```sh
IFS=' ' read -r method target version || exit 1
```